Claude can help a presenter prepare for the question-and-answer (Q&A) portion of a talk. In Claude.ai, the user asks Claude to anticipate, based on the presentation, the questions an audience such as professors might ask, along with counter-arguments and opposing viewpoints to address. The user then gives their own responses, and Claude helps strengthen those answers. The exercise develops the presenter's thinking and provides practice beforehand.